**Linking users straight to a connector's listing**

Developers who want their own documentation or a **Connect to Claude** button to lead users directly to their connector in the Claude directory can use the listing URL, which is permanent:

```text
https://claude.ai/directory/connectors/SLUG
```

Renaming the connector does not alter this address. The dashboard allows display name changes, while the final part of the URL is locked once the connector is published. That fixed part is the directory slug.